**Whose terms cover the Autodesk Fusion connector for Claude?**

Autodesk's terms apply to it. The Autodesk Fusion listing in the Claude marketplace states that your use of the connector is subject to the Autodesk Terms of Use, and it links to them at https://www.autodesk.com/company/terms-of-use/en/general-terms. The connector in question is the Fusion MCP server, which joins Claude to a live Autodesk Fusion session so that Claude can send tool requests and perform real-time modeling in Fusion. A designer who adds it to Claude to create, modify, or inspect CAD geometry is using it under those Autodesk terms.